**A returning customer gets a new profile and can't link it**

Say an app created a fresh user profile for a customer whose Claude organization was connected earlier through an older one. The developer can keep billing through the older profile, or unlink it and have the customer approve once more with the refused one. First, find the older profile marked **Linked** on the User profiles page (platform.claude.com/customers/user-profiles) and have the customer confirm the linked organization is theirs. Claude Platform OAuth linked billing, in beta, reports this case as `user_profile_already_linked`, described as `This organization already has an active connection`.